**Q: More tools means more options, so Claude should only get better as I add them. Am I wrong? We're at 65 and climbing.**

That assumption breaks down at your size. Claude's ability to pick the right tool degrades once more than 30–50 tools are available, and 65 is past that range. This is a good reason to try the tool search tool in the Claude API, which is available on Claude 4.5 and later models. With it, Claude searches your catalog and loads a small, focused set of relevant tools on demand, then chooses among those. Because the choice is made from that narrow set, selection accuracy stays high even when the catalog reaches thousands of tools.